Suppose a team runs an MCP server for an internal system, and the server is located in the team's private network. The Claude Platform feature that allows a connection to a server in that location is MCP tunnels. Its release status on May 19, 2026, the date it arrived, was research preview.